An operations lead ran a pilot in which IT loaded an AI assistant into Office directly from an install file. The pilot went well, and she now wants the team on the store version, but her testers worry about losing the skills they uploaded.

Claude for M365 keeps stored data intact when a user moves from a sideloaded manifest, meaning one installed outside the store, to a store listing. The reverse move is equally safe. Both installs are served from `https://pivot.claude.ai`, and browser storage on the device is keyed to that address.

Two details belong in her plan. Leaving both installed shows two entries in Office with one shared history, so one should be removed. Also, if the pilot used the custom third-party manifest instead of the standard one, storage stays intact but the history list changes, because the connection mode differs.